**Q: I'm brand new to Temporal Cloud. I assume the Temporal plugin for Claude just hands me a list of setup instructions that I then have to carry out myself, right?**

No. The plugin includes a skill named `temporal-cloud-setup`, and its marketplace description says that it sets up Temporal Cloud and runs a sample Workflow on it for the user, "doing the work end to end." The skill's stated job is to perform the setup on your behalf and to run that sample Workflow on Temporal Cloud as well. Your situation matches its intended use, since it is meant for when a user wants to set up Temporal Cloud or get started on Temporal Cloud.